# How a model call and a tool call appear in Claude for M365 traces

Claude for Excel, PowerPoint, Word and Outlook can send its audit trail to an OpenTelemetry collector that an organization operates. The option is available to Claude Enterprise organizations and to direct-provider deployments on Amazon Bedrock, Google Cloud Vertex AI, Microsoft Foundry, or an LLM gateway. Each user turn produces a tree of spans under a root named `agent.query`.

Directly below that root sits `agent.stream`, a span of SpanKind `CLIENT`. The add-in creates one for every model API call in the main conversation. Requests that tools send to a model by themselves are recorded as `agent.subagent_stream` instead, and a few requests, such as the check of a memory before it is saved, produce no span at all.

An `agent.stream` span describes the request and its result. `model` holds the model ID, `max_tokens` the output limit requested, and `agent.message_count` the number of messages in the conversation when the stream began. `input_tokens` and `output_tokens` count billed tokens, and `stop_reason` takes values such as `end_turn`, `tool_use` and `max_tokens`. The add-in asks for prompt caching on every call. `cache_read_tokens` (served from the cache) and `cache_creation_tokens` (written to it) are copied from the provider's response and are left out when the provider does not report them.

A tool call is recorded in an `agent.tool_execution` span, SpanKind `INTERNAL`, with at most one span per call. This span is the primary record of what the model did to the document. Its parent is normally the `agent.stream` span of the call that requested the tool. If the tool starts after that model call has ended, the parent is `agent.query`. Calls made by a PowerPoint slide worker are the exception: they sit under the `delegate_slides` call's span.